At a language-tutoring startup, engineers keep a shared spreadsheet where they note each time someone changes a workspace or webhook, or asks for higher rate limits. People forget to fill it in. The tutoring app runs on Claude Platform on AWS, which Anthropic operates and customers access through an AWS account.

AWS CloudTrail already records these operations when they go through the AWS gateway. It sorts operations into Management events and Data events, and Management events are logged by default. On Claude Platform on AWS, the Management category covers operations on:

- workspaces
- external keys
- telemetry destinations
- compliance
- vaults
- webhooks
- rate limit increase requests

The team can look up workspace changes, webhook changes and limit requests among CloudTrail's Management events. The extra data event logging configuration, which inference calls need, isn't required for any of these seven operation types.